You want a fresh token for a working MCP tunnel and have no wish to lose the tunnel itself. The token is the value that the tunnel stack inside your network dials in with. Avoid **Archive** here: an archived tunnel refuses connections from that instant and never returns. What you need invalidates the old token, issues a replacement, and leaves established cloudflared connections running. In the Claude Console that action is **Rotate token**. Both actions belong to MCP tunnels, a Claude Platform research preview available by access request.